# Troubleshooting: Track Changes is still on after Claude for Word applied suggestions

**Symptom.** A document had Track Changes off, Claude for Word applied a batch of suggestions as tracked changes, and Track Changes is now on.

**Normal behavior.** For such a batch, the add-in stores a random identifier in the document under the add-in setting `claude.trackingSwitchedOn` and switches Track Changes on for its writes. Once Track Changes is back off, it removes the value. During the batch it also keeps a copy of the identifier in the browser's local storage, along with the start time and the document's file path or URL if there is one.

**Cause.** The task pane closed before that cleanup, or Word did not turn Track Changes off. The value then remains in the document.

**What happens next.** When the pane next opens in that document with write access, the add-in deletes `claude.trackingSwitchedOn`. It turns Track Changes off as well only when all three conditions are true:

1. The pane is running in the same browser profile.
2. The document is at the same path or URL.
3. The batch began less than 10 minutes earlier.

Reopening the pane the following morning, or after moving the file to another folder, therefore clears the value but does not turn Track Changes off.

**The local copy.** A copy that outlasts its batch has no time limit. It goes away when the pane opens in a document holding the same identifier, or when a later batch of this kind replaces it.

**If the file was already shared.** The value contains no user information and no conversation content. Office does save it in the file with a reference to the add-in, so it travels with the document, and the file shows that the add-in was used with it.